**I copied `unsupported_request_behavior` from a Python teammate into our Java service and it doesn't compile. What are the names in each Claude SDK?**

This option on the helper for message threads (beta) makes the helper go on without `thread` after a `thread_unsupported_request` error. Its spelling depends on the language:

| SDK | Option | Value |
| --- | --- | --- |
| Python | `unsupported_request_behavior` | `continue_unthreaded` |
| TypeScript | `unsupportedRequestBehavior` | `continue_unthreaded` |
| PHP | `unsupportedRequestBehavior` | `continue_unthreaded` |
| Java | `unsupportedRequestBehavior` | `CONTINUE_UNTHREADED` |
| C# | `UnsupportedRequestBehavior` | `ContinueUnthreaded` |
| Go | `UnsupportedRequestBehavior` | `BetaMessageThreadUnsupportedRequestBehaviorContinueUnthreaded` |
| Ruby | `unsupported_request_behavior` | `:continue_unthreaded` |

For Java, set `unsupportedRequestBehavior` to `CONTINUE_UNTHREADED` when you create the helper.